An agent that never touches most of its tools can still pay for them. In a 20-issue triage job that Anthropic ran on Claude Sonnet 5 on August 19, 2026, no run called any tool from the added catalog, yet growing the total from 7 tools to 502 moved the cost per run from $0.55 to $1.02. Prompt caching was enabled, and each figure averages three runs at list prices. What drove the near-doubling was the set of loaded tool definitions, sent in full rather than deferred behind tool search.